**`thinking.type: enabled` has no effect on a prefilled request**

`thinking.type` with the value `enabled` asks for extended thinking in the Claude Messages API. A prefill, which is an `assistant` message in the last position of `messages`, overrides it on Claude 4.5 and earlier models. The API accepts the prefill, returns no error, and treats thinking as off for that request. As a result, the response's `content` holds no `thinking` block. This differs from trailing whitespace or `output_config.format`, each of which gets a prefilled request rejected with a 400 error.